**I've been building agents for a while. My understanding is that the Cursor webinar on Claude Opus 4 gets into agent design and prompting for code, beyond the editor itself. Is that right?**

Yes. The on-demand webinar "How Cursor is pioneering new coding frontiers with Claude Opus 4," on claude.com, lists best practices for building AI agents among its topics, along with best practices on prompt engineering for coding. It also covers how Cursor, the maker of an AI code editor, optimizes Claude's performance, with technical strategies for optimizing performance named as a takeaway. A further topic is how to get the most from Claude Opus 4, for which the listing promises expert insights.